A retail chain wants every store's network permitted to use its Claude-based inventory assistant. The developer has 800 entries to load into an empty list and wonders whether one upload will do, or whether a single huge block would be simpler.

The IP allowlist Admin API on Claude Platform (beta header `admin-ip-allowlist-2026-10-22`) sets these size limits:

| What is limited | Maximum |
| --- | --- |
| Ranges held in the list | 1,000 |
| Additions plus removals per request | 450 |
| Widest IPv4 range that can be added | `/8` |
| Widest IPv6 range that can be added | `/32` |

The 800 entries fit in the list, but they need at least two writes. A new block wider than `/8` or `/32` is refused. An existing range or list that already exceeds the limits may remain, although an over-limit range cannot be added back once removed.